**Q: I believed a repo's token was fixed once the session was created. Do I have to start a new Managed Agents session to swap it?**

No. Claude Managed Agents mounts a GitHub repository as a session resource, and the Go SDK can rotate that resource's authorization token on an existing session. Look up the resource ID first, then update it:

```go
listed, err := client.Beta.Sessions.Resources.List(ctx, session.ID, anthropic.BetaSessionResourceListParams{})
if err != nil {
    panic(err)
}
repoResourceID := listed.Data[0].ID

_, err = client.Beta.Sessions.Resources.Update(ctx, repoResourceID, anthropic.BetaSessionResourceUpdateParams{
    SessionID:          session.ID,
    AuthorizationToken: "ghp_your_new_github_token",
})
```

The IDs trade places between the calls. `List` takes the session ID positionally, while `Update` takes the resource ID positionally and the session ID in the `SessionID` field. The new token is a plain string.